**Q: After Claude looked at my bank data, it gave me a .csv but wouldn't build an Excel file. What changes in a chat once my accounts are used?**

That's a known limit of chats that use accounts linked through Personal Finance (beta; Pro, Max, and Ultra plans; US only). In such a chat, Claude can still display text and tables and produce plain text files like .csv, but it may be unable to run code or work with Word, Excel, PowerPoint, or PDF files.

Memory changes as well. Once your accounts have been used in a chat, Claude is designed not to save anything from it to memory and not to search it later. The chat, title included, is also left out of your monthly recap.